After disabling dynamic workflows (beta) on a self-hosted Claude Managed Agents server, you can confirm the result with a request that should fail. Submit an agent creation request whose multiagent configuration explicitly enables workflows:

```json
{ "type": "multiagent_20261001", "workflows": { "type": "enabled" } }
```

If the change took effect, the response has status `400` and includes the words `this server runs no workflows`.